An engineering manager, Diego, wants his team to stay on agreed models in Claude Code and also wants a record of every time a session's model changes. A written guideline has done neither.

Claude Code offers two hook events here, a hook being a user-defined handler that runs automatically at a lifecycle point. `PreModelSwitch` fires before Claude Code applies a model switch that the user or a client requested, and it can block the switch. `PostModelSwitch` fires after the session's model changes. It has the wider reach, because it includes changes Claude Code makes on its own, such as restoring the model when a session is resumed.

Diego puts his allow-or-block check on `PreModelSwitch` and his log on `PostModelSwitch`. A log built on `PreModelSwitch` alone would be tied to requested switches and is not the place to record a model restored on resume.